**Could I get a checklist for continuing a Claude turn where my tool and a server tool were called in parallel?**

When the Messages API returns `stop_reason: "tool_use"` with a server tool call still waiting, the follow-up request needs:

1. All earlier messages.
2. The response's `content`, unchanged, as an `assistant` message.
3. A user message made only of `tool_result` blocks, one per client `tool_use` block.
4. The same `tools` array, so the waiting tool remains defined.
5. The container ID, if the response includes a `container`.
6. The same `mcp_servers`, if the waiting block is `mcp_tool_use`.

Apply this to every `tool_use` response and your loop never has to detect a waiting server tool. Requests that enable Resumable Messages (beta) follow that feature's steps instead.